**Q: I thought `except ResultError` caught every failure in the Claude Agent SDK. Last night my reviewer's process was killed, and no failure line showed up in the log. Why not?**

`ResultError` is narrower than that. In the Claude Agent SDK for Python, it surfaces a terminal error result, such as the one produced by exceeding `max_turns` or `max_budget_usd`. A failure with no terminal result, such as a CLI process killed mid-run or a connection that never opens, raises its own exception type, which escapes an `except ResultError` catch.

In the Claude Cookbook's scheduled repository reviewer, no failure line prints in that case. The run still exits non-zero and never prints its completion line. Those two signals hold for both failure classes, so check the exit status and the completion line instead of looking only for a failure line.